Rafael manages finance operations and worries that a colleague's budgeting workflow, fine when first checked, could be changed later and reach everyone unexamined. Setting Publishing to "Requires review" in Claude Enterprise addresses that. Publishing controls member submissions of skills (packaged workflows Claude loads for a task) and plugins (bundles of skills and other components) to the organization library. Under "Requires review", each submission and each later version waits for approval. The approver is an Owner or anyone whose role has Libraries set to "Can manage". No one can approve their own submission, so if Rafael holds that permission and submits a skill, someone else must sign off. During review, the approver also chooses whether everyone or only specific groups get the item, so the budgeting skill can go to the finance group alone.